# Account Changes and Refunds for Claude Usage Credits: Questions and Answers

Usage credits are purchased by Claude Pro, Max, and Ultra subscribers to keep working after their plan's included limits are used up. These answers cover what happens to that money when an account changes.

**Can I get a refund if I cancel my subscription?**
No. Usage credit purchases are non-refundable, and cancelling does not alter that.

**What if I delete my account?**
Deleting the account also brings no refund.

**Are there account changes that do trigger a refund?**
Four of them do, for credits you bought directly from Anthropic:

- You upgrade to Team in place.
- You move your personal account to an organization.
- You close the account using the **Start fresh** option.
- The account closes at a domain claim deadline.

**Do those four cases return credits I've already spent?**
They don't. Credits that have been used are never refunded.

**Is there any other exception to the non-refundable rule?**
Exceptions apply where local law requires them, and in cases of fraud.

**I'm keeping my account. How do I find out when my remaining credits expire?**
Open the **Usage** page in Settings, where your expiration dates are shown. Anthropic also sends an email before your purchased credits expire, so you get notice ahead of the date.